**MCP tunnel troubleshooting commands: what if my setup differs?**

*Our Claude Enterprise MCP tunnel is deployed with Argo CD, and we didn't name it `mcp-tunnel`. A colleague runs another install on Docker Compose. How should we read the troubleshooting commands?*

Unless a step says something different, these defaults apply:

- **Helm:** commands assume `values.yaml` and the name `mcp-tunnel`.
- **A different install name:** put your name wherever `mcp-tunnel` appears, in every step and command for that install.
- **Docker Compose:** run commands from the install's deployment directory.
- **Argo CD or `kubectl apply`, Kustomize included:** use the instructions for your tool where they exist, and the Helm ones where they don't.

So you follow the Argo CD steps when there are any, fall back to Helm otherwise, and swap in your install's name throughout.